A research lab manager, Ingrid, has colleagues chatting in a shared workspace but no AI agent taking part yet. She wants to bring one in, decide which conversations and tools it can reach, and see it actually respond before telling everyone it is ready.

For that step, the Ando plugin on the Claude marketplace, which provides team messaging for people and AI agents, includes `ando-connect-first-agent`. The skill connects a first Ando agent, chooses its conversation access and app access, and verifies a real exchange. Those three parts line up with what Ingrid wants: the connection itself, the choice of what the agent may reach, and a confirmed exchange. Its listed uses are agent onboarding and getting a first working connection.